**Healthy and Unhealthy Signs in a Zoom Meeting SDK Build**

According to the Meeting SDK runbook in the partner-built Zoom plugin (Anthropic's knowledge-work-plugins repository), a Meeting SDK MVP requires a signature endpoint together with a frontend join through `ZoomMtg` or `ZoomMtgEmbedded`. The runbook's probes and its wrong-path detector, which distinguishes SDK work from REST work, describe how such a build should look and what signals trouble.

| Item examined | Expected | Sign of trouble |
|---|---|---|
| Signature endpoint | JSON with a non-empty signature | A generic 404 or 502 page |
| App page | Valid HTML | A generic 404 or 502 page |
| Errors from the join call | Actionable SDK errors | Generic 404 HTML |
| Browser console | No obvious blocks | Mixed-content or CORS blocks |
| How users join | SDK join calls | `join_url` links, which indicate the REST path |

The first two rows can be tested with the runbook's validation commands, where `MEETING_SDK_BASE_URL` is the base address of the app:

```bash
curl -sS -i "$MEETING_SDK_BASE_URL/api/signature"
curl -sS -i "$MEETING_SDK_BASE_URL"
```

One command checks that the signature endpoint responds with JSON, and the other checks that the app page is reachable and returns HTML.

The last row has a companion rule with a condition attached. Code that depends on `GET/POST /v2/meetings` is on the wrong path, in the runbook's terms, when the user asked for an embedded in-app join experience.